**Q: I created my self-hosted Managed Agents environment through the Claude API. Which endpoint gives me the credential for the worker?**

None does. The credential is called an environment key, it authenticates the worker (the process that runs tool calls on your host) to the environment's queue, and only the Claude Console can generate it. That holds even when the environment came from the API. Open the environment in the Console and click **Generate environment key**.

On the worker host, export the key together with the environment ID, and the `ant` CLI worker reads both:

```bash
export ANTHROPIC_ENVIRONMENT_KEY="sk-ant-oat01-..."
export ANTHROPIC_ENVIRONMENT_ID="env_..."
```

This applies to the self-hosted sandboxes beta on the Claude API. On cloud platforms, Console-generated environment keys don't work, and the worker uses that platform's credentials.